`RepResult.scores` holds the metric values for one repetition (rep) of one variant on one test case. It belongs to hillclimb state schema v2 in the claude-api skill, where `state.json` is the handoff from an adapter, which reads the run directory, to the renderer, which produces `report.html`. The field maps each metric id to a number, and no other `RepResult` field lacks the optional marker.

```json
{ "scores": { "correct": 1, "clarity": 7.5 } }
```

The keys `correct` and `clarity` are example metric ids, each matching the `id` of a `Metric`.